A letter that a law school clinic sends to a client is part of the case's communication history, so it belongs in the contact record alongside calls and emails. Anthropic's legal-clinic plugin, published in the claude-for-legal repository, connects two skills for this purpose. Once `/client-letter` has produced a letter and the letter has gone out, the next step is an offer to record it as an outgoing communication. The skill that sets this guidance and holds the entry is `/client-comms-log`.